**`process.owner` and `enduser.id`**

`process.owner` and `enduser.id` are the two resource attributes that identify the user in the OpenTelemetry export of Claude Desktop on third-party (3P). `process.owner` is the operating-system login name. `enduser.id` is the signed-in user's identity, the same identity that the app shows in the account menu. Every record on the streams from the Claude tab, Code sessions and the app carries them, although `endUserAttribution` set to `false` removes `enduser.id`. The attributes are attached only to this export, and Anthropic-bound telemetry does not carry them.